**`foreign_prefix`: cause, fix and the branch exception**

`pattern=foreign_prefix`, reported with `kind=unrelated`, means that a thinking block from one Claude API conversation was sent in another. It appears on models with preserved thinking, such as Claude Fable 5.1 and Sonnet 5.5+. The cause is a session-keying bug rather than a prefix edit, and the fix is to correct the key. Reasoning does not transfer to a new conversation. A branch keeps it only by replaying the history unchanged up to the fork, and anything else starts from a summary.